A sailing club's marine-forecast bot runs on Claude Haiku 4.5 (`claude-haiku-4-5-20251001`) and writes the first words of each bulletin itself, as `Wind:`, so that every bulletin opens the same way. That technique is a prefill: text in an `assistant` message placed last in `messages`, which Claude continues. Claude 4.5 and earlier models accept one unless the model is retired on the platform in use.

Before adding features, the developer has three limits to check on these models:

* A prefill that ends with whitespace gets a 400 error, so `Wind:` can't carry a trailing space.
* Setting `output_config.format` (structured outputs) in the same request also gets a 400 error.
* Setting `thinking.type` to `enabled` (extended thinking) raises no error, but the Claude API treats thinking as off.

The third limit is the easy one to miss, because the request succeeds.